Workflows in Claude Code, Anthropic's agentic coding tool, received two improvements in version 2.1.353. In cloud sessions and Remote Control sessions, a workflow can continue by itself after a restart. A workflow that is resumed also no longer reruns the agents that had finished out of order.